**Timeline of a multi-segment QuickDesign job with an edit per segment**

This sequence follows the confirmation rules in the QuickDesign skill from the anthropics/claude-plugins-community repository. A banana edit is an edited reference image from a Nano Banana model, and each one feeds a run of Seedance 2.0 R2V (reference-to-video).

**Plan.** Claude emits the plan summary, known as Gate 1. It costs 0 credits, and catching a wrong duration or resolution at this point saves 100%.

**Consent to the plan.** The user replies "go", "proceed" or "yapalım". Those words cover the next action, generating the edit. They say nothing about an image that has not yet been rendered.

**First edit.** Claude generates the banana edit for segment 1 only, at 12-48 credits, and shows it. The skill estimates that spotting wrong framing or composition now saves 50× downstream.

**Approval.** If the edit looks good and the user is paying attention in an active session, one short approval turn is enough. In an autonomous or wakeup-driven session, Claude leaves the Seedance launch for the next turn, after an explicit signal from the user.

**First render.** Seedance R2V runs for segment 1 at 400-600 credits. A wrong result means the credits are already burnt and the run must be repeated, for 2x the original cost.

**Next segment.** Only now does Claude move to the edit for segment 2, and the cycle repeats: generate, show, approve, render. The skill rules out firing all the banana edits in parallel and presenting several references at once.